A publisher's developer wants to copy the manuscripts and drafts that editors work on in claude.ai into an editorial archive. His plan begins with one call that returns every file in the organization, and he can't find it.

The Compliance API for Claude Enterprise downloads files and artifacts by ID and doesn't list them independently. Artifacts are versioned documents that the assistant generates or updates. The one exception is the set of artifacts returned by List code artifacts, such as Claude Docs documents.

His archive job therefore collects IDs first. It pages through List chats, calls Get chat messages for each chat, and reads the `files`, `generated_files`, and `artifacts` arrays on every message, any of which can be `null`. Uploads made at the project level get their IDs from the project attachments endpoint. A call to List code artifacts adds the separately listed artifacts.